`@app.route("/webhook", methods=["POST"])` declares a Flask receiver for Claude Managed Agents webhooks in Python. The route verifies with the beta method `unwrap()`, skips event IDs it has seen, dispatches on the type, and acknowledges with 204. `seen_event_ids`, `notify_user` and `alert_oncall` are supplied by your application.

```python
import anthropic
from flask import Flask, request

client = anthropic.Anthropic()
app = Flask(__name__)


@app.route("/webhook", methods=["POST"])
def webhook():
    try:
        event = client.beta.webhooks.unwrap(
            request.get_data(as_text=True),
            headers=dict(request.headers),
        )
    except Exception:
        return "invalid signature", 400

    if event.id in seen_event_ids:
        return "", 204
    seen_event_ids.add(event.id)

    data = event.data
    match data.type:
        case "session.status_idled":
            session = client.beta.sessions.retrieve(data.session_id)
            notify_user(session)
        case "vault_credential.refresh_failed":
            alert_oncall(data.vault_credential_id)

    return "", 204
```